**Can I rely on email and name to identify users in Claude's cost report?**

*I planned to join the cost rows to our staff list by email. Is it always filled in, even for people who left?*

It can be null, so `user_id` is the safer join key. In the Claude API's beta `GET /v1/organizations/analytics/cost` endpoint, a `user_actor`'s `email_address` is the user's current address, including for most former members. It is null for deleted accounts and for system-minted service accounts, and it can be withheld for a former member.

`name` is the current full name. It reads `"Deleted User"` when the account has been deleted, or when the user is no longer a member and the organization hides removed users' names. Otherwise it is null when the user has not set a name or when `email_address` is withheld.